**Storing templates, diagrams and lookup tables in an Agent Skill**

*I have a document template, a couple of diagrams and a schema that my skill relies on. They aren't code and they aren't really docs. Which folder fits?*

Those belong in `assets/`, the optional directory that the Agent Skills format recommends for static resources. It covers three kinds of content:

* **Templates**, including document templates and configuration templates
* **Images**, such as diagrams and examples
* **Data files**, such as lookup tables and schemas

All three of your items fall into one of those groups. For comparison, executable code conventionally goes in `scripts/`, and documentation for the agent to read goes in `references/`. The `assets/` directory is a convention, so a skill without static resources can omit it.